**From setup to a first task: the practical sequence in the Claude connectors webinar**

The webinar "Connectors: put Claude to work in the tools you use every day," which Anthropic and its partner Andela scheduled for December 18, 2026, listed its practical lessons in an order that an attendee could follow. Connectors link Claude to tools such as email, calendar, files and chat.

1. **Add a connector.** The webinar was set to show where connectors are located in Claude and how one is added.

2. **Decide what needs approval.** The same lesson was to teach the user to choose which things Claude can do on its own and which need the user's approval.

3. **Write a request for action.** Under the heading "How to ask for action," the session planned to teach a request with three parts. Such a request says what to do, says where to do it, and says what the user wants to review first.

4. **Watch it on real work.** Live demos were planned, all of them using fictional data. In one, the task was finding the emails that still await the user's reply. In another, a daily spreadsheet was to be turned into a report.

5. **Apply it to a personal task.** The take-home item was a challenge lasting one week, asking each attendee to pick a task of their own and put a connector to work on it.